**Should my client append streamed Claude text or replace it? I've seen sample code doing each.**

That depends on the API version the sample was written for. Claude API version `2023-06-01` made streamed completions incremental, so each piece holds only the new text:

```
" Hello", " my", " name", " is", " Claude."
```

In the earlier format, every piece repeated all the text so far:

```
" Hello", " Hello my", " Hello my name", " Hello my name is", " Hello my name is Claude."
```

Replacing the text suited that older, cumulative format. With the incremental format from `2023-06-01`, append each piece to what you already have. Code that replaces would end up showing just `" Claude."` for the example above.